The Lens Studio AI extension for Claude counts content generation and debugging among its key features. Its Claude marketplace listing states that the extension can generate three kinds of content with GenAI (generative AI): 3D models, textures, and face masks. It can also debug and analyze a user's Lens with what the listing calls "AI-powered insights". The Lenses in question are made for Snapchat and Spectacles.